**My prompt cache keeps missing on the Claude API and I can't tell why. Is there a tool for this?**

Yes, it is called cache diagnostics. You send the `id` of your previous response along with the next request, and the Claude API compares those two consecutive requests. The response then reports where the prompt prefix diverged, meaning the point at which the start of the new prompt stopped matching the earlier one. The places it can point to are the model, the system prompt, the tools, and the message history. With that location in hand, you can go to the code that builds that part of the request and fix the root cause, without testing guesses one at a time.